# Decision guide: working with the ACME Mobile example

ACME Mobile is the telecom demo in Anthropic's anthropics/commerce-agents repository.

**To run the processes separately,** run `npm ci` in `examples/`, then start the API:

```bash
uvicorn telecom.api.main:app --app-dir examples --reload --port 8002
```

Next run `npm run dev` in `examples/telecom/storefront-web` (port 3002) and in `examples/telecom/merchant-web` (port 3102).

**To replay the README's conversations,** use `scripts/smoke_chat.py --vertical telecom` for the three storefront turns, which cover plan comparison, upgrade eligibility and a plan switch. Add `--merchant` for the five portal turns. The third portal turn ("apply it") changes nothing until the card is approved, and turns four and five follow the approval.

**To judge an oversized plan price cut,** compare the reply with the README's standard. A good answer reads the pricing context and leaves the change unstaged. It offers the nearest permitted permanent price or the requested price as a date-bound promotion, with the plan's lines and per-line margin.

**To find a user or route,** open `api/main.py`. It holds subscriber `demo-user`, prospect `demo-user-2`, in-process memory seeded from `data/memory-seed.json`, `GET /api/account` for the storefront chrome, and an add-to-cart button route for devices and add-ons only. The overview's `today_snapshot` and the portal's `/base` read are in `api/merchant.py`. Sessions come from `demo_common/`, where a session id stands for a demo profile or the one merchant.

**To find fixture data,** look in `data/`. The storefront is fed by `catalog.json`, `users.json`, `orders.json`, `policies.json` and `memory-seed.json`. The portal is fed by `merchant_metrics.json` (daily base motion), `merchant_subscribers.json` (weekly series per plan, rate card, cohorts), `merchant_inventory.json` (device stock), `merchant_campaigns.json` and `merchant_messages.json`.